**My Claude Message Batch came back with a mix of errors: `overloaded_error`, `api_error`, and one `billing_error`. Which are safe to resend as they are?**

The first two. When an `errored` result in a Message Batch on the Claude API has the error type `api_error` or `overloaded_error`, the problem was on Anthropic's side. Put those requests in a new batch without changing them.

Treat the `billing_error` differently. For other error types, such as `billing_error` or `not_found_error`, look up what the error means, then check both the request and your account settings before sending it again. One type has its own rule: `invalid_request_error` means the request's format or content isn't valid, so it must be fixed before it's resent.